**Which skill in Attribution PPC & Organic - Automations.app helps decide where to invest?**

Use `attribution-budget-decisions`. In this Claude marketplace plugin, it is the skill to use when paid and organic investment recommendations are the primary task. The listing says it translates observed performance into a bounded plan, and that it separates observed averages from incremental projections. In other words, averages taken from performance that was actually observed are kept apart from projections of incremental results, so the plan shows which figure is which. All 16 skills in Attribution PPC & Organic - Automations.app are described as read-only, and `attribution-budget-decisions` is one of them.